# Depending on published libraries instead of copying them

Greta leads a team whose plugin relies on one npm tool and one Python library. She would rather have them downloaded than copy their code into the repository. Her organization has Verified status, so its plugin in the Claude plugin directory can run packages from npm or PyPI, under these requirements:

- For npm, use an exact version such as `npx -y <package>@1.2.3`.
- For Python, use `uv run` with `--locked` or `--frozen`, and commit `uv.lock`.
- In hooks, skills and scripts, a lockfile, which pins every package, is required as well.

Verified status doesn't override the developer portal's validation report. A finding marked **Blocking** still stops submission. Validation blocks a `node_modules` folder beside `package-lock.json`, for example, and a `package-lock.json` with Git conflict marks, so Greta checks for both before selecting **Validate**.